To keep things tidy, the developer of a currency converter for backpackers reduced every exchange-rate problem to the string `"failed"`. The app runs `claude-opus-5-6` on the Claude API, and that one word is all the model receives when the rate provider throttles requests.

A bare `"failed"` leaves Claude guessing about both the cause and the remedy. The `content` of a `tool_result` block, which is the app's reply to a tool call, should state what went wrong and what Claude should try next:

```json
{
  "type": "tool_result",
  "tool_use_id": "toolu_01",
  "content": "Rate limit exceeded. Retry after 60 seconds.",
  "is_error": true
}
```

This message names the problem and a next step, which gives Claude the context to recover or adapt. Since Claude might respond with another call to the same tool, the app's loop should also limit the retries it permits.